**`stop_reason` after a request for as many tokens as possible**

`stop_reason` shows which limit applied when a Claude Messages API request asks for as much output as it can get. `model_context_window_exceeded` means the response received the most tokens possible given the input size. `max_tokens` means it received exactly the number requested. The Anthropic Python SDK snippet below counts any other value as natural completion, and it reads the generated count from `response.usage.output_tokens`.

```python
match response.stop_reason:
    case "model_context_window_exceeded":
        print(f"Generated {response.usage.output_tokens} tokens (context limit reached)")
    case "max_tokens":
        print(f"Generated {response.usage.output_tokens} tokens (max_tokens reached)")
    case _:
        print(f"Generated {response.usage.output_tokens} tokens (natural completion)")
```